The setup file for customer-owned storage on Amazon S3, under Enterprise Frontier Safeguards (EFS, beta), takes one of two forms: a CloudFormation template or a Terraform file. You receive it from the **Create in AWS** step. Inside is the full policy of each role that gives Anthropic access to your bucket, covering every action and every condition. Go through the file before running it.